**Q: Am I correct that the Engineering plugin's deploy checklist keeps going after the release is live, with follow-up tasks like the changelog?**

That's correct. The `/deploy-checklist` skill in the Engineering plugin of Anthropic's knowledge-work-plugins repository has a Post-Deploy list in its template, and the changelog is one of its four items:

```markdown
### Post-Deploy
- [ ] Confirm metrics are nominal
- [ ] Update release notes / changelog
- [ ] Notify stakeholders
- [ ] Close related tickets
```

One item is a technical check, confirming that metrics are nominal. The remaining three are communication and housekeeping: updating the release notes or changelog, telling stakeholders, and closing the tickets related to the release. This list follows the Pre-Deploy and Deploy lists in the template.